Giving an agent on the Claude API a place to save notes takes one small addition to each request. You don't write an input schema, as you would for a custom tool, and you don't send a beta header. You add a two-field entry to the request's tools list, with a name of `memory` and a type of `memory_20250818`. In Python:

```python
{"type": "memory_20250818", "name": "memory"}
```

This entry switches on the memory tool. It makes the tool available to Claude, while the saving and reading of notes remain the job of your own code.